Copying the Python SDK line that added someone to a Claude Enterprise group and changing only the method name gives the wrong argument layout for a removal. Adding puts the group ID first and passes `user_id=` by keyword. Taking a person out reverses this: the `user_`-prefixed ID goes first, followed by `rbac_group_id=`. The correct call for this Admin API operation is `client.beta.organization.rbac_groups.members.remove`, written like so:

```python
import anthropic

client = anthropic.Anthropic()

removed_member = client.beta.organization.rbac_groups.members.remove(
    "user_01AbCdEfGhIjKlMnOpQrSt",
    rbac_group_id="rbac_group_01UvWxYzAbCdEfGhIjKlMn",
)

print(f"user_id: {removed_member.user_id}")
```